# Briefing: security advice in the Kubernetes Operations example skill

**The file.** The plugin-structure skill of Anthropic's plugin-dev plugin (anthropics/claude-plugins-official) includes an advanced plugin example built around a sample plugin, enterprise-devops. Its skill file `skills/kubernetes-ops/SKILL.md` is named Kubernetes Operations and carries `version: 2.0.0`. The description's first sentence reads, "This skill should be used when deploying to Kubernetes, managing K8s resources, troubleshooting cluster issues, configuring ingress/services, scaling deployments, or working with Kubernetes manifests."

**Where data belongs.** The skill separates configuration by sensitivity. Environment-specific settings, application configuration files and feature flags are non-sensitive and go in ConfigMaps. API keys and tokens, database credentials and TLS certificates are sensitive and go in Secrets.

**Handling secrets.** For production, the skill advises external secret management such as Vault or AWS Secrets Manager. Secrets should never be committed to git, should be rotated regularly, and should have access limited with RBAC.

**Pod hardening.** Pods should run as a non-root user, use a read-only root filesystem and drop unnecessary capabilities. The skill expresses this in a security context:

```yaml
securityContext:
  runAsNonRoot: true
  runAsUser: 1000
  readOnlyRootFilesystem: true
  capabilities:
    drop:
      - ALL
```

**Traffic between pods.** A NetworkPolicy restricts pod communication. The sample policy selects pods labeled `app: api` and allows ingress to them from pods labeled `app: frontend`:

```yaml
apiVersion: networking.k8s.io/v1
kind: NetworkPolicy
metadata:
  name: api-allow
spec:
  podSelector:
    matchLabels:
      app: api
  ingress:
    - from:
      - podSelector:
          matchLabels:
            app: frontend
```